Hana runs a Model Context Protocol (MCP) server for a design studio's asset library. It already pushes a message whenever its tools change, and she has just added an expiry time to its responses. She considers deleting the push code as redundant.

MCP proposal SEP-2549 (Final, created 2026-04-09) keeps both mechanisms because they serve different use cases. A `list_changed` notification, such as `notifications/tools/list_changed`, invalidates a client's cached list immediately, which is valuable on long-lived connections. The time-to-live field `ttlMs` is optimized for stateless transports and for reducing unnecessary polling.

Hana can advertise `listChanged: true` and return `ttlMs` together. Clients then skip refetches while a list is fresh and SHOULD re-fetch when a notification arrives, whatever time remains. A server MAY also provide `ttlMs` without advertising `listChanged: true`, leaving clients to rely on the TTL entirely. The current MCP specification governs any later changes.